Customer-managed encryption keys (CMEK) leave control of the key with the customer, even though Anthropic uses that key to encrypt certain data that Claude stores at rest. Because the key lives in the customer's own AWS KMS, Google Cloud KMS, or Azure Key Vault, the customer can do three things with it: rotate the key, audit how it is used, and remove Anthropic's access.